Marisol runs IT for an architecture firm. The firm keeps a collection of add-ons for Claude, and she is tired of deciding who gets each new one every time a colleague contributes another.

In the beta Claude API, such a collection is a plugin marketplace, the place where Plugins live, and an installation setting says which members a Plugin is for. One path lets her read the marketplace and set its default:

```
GET  /v1/organizations/plugin_marketplaces/{marketplace_id}
POST /v1/organizations/plugin_marketplaces/{marketplace_id}
```

`GET` retrieves the plugin marketplace by ID. `POST`, named Update Plugin Marketplace, sets the default installation setting of one of the organization's own marketplaces. Every Plugin in it without a setting of its own gets this default as its organization-wide setting. That includes Plugins added later, so Marisol sets the default once and future additions without their own setting receive it.